**How do I make streamed tokens show up right away in my terminal?**

*First time streaming from the Claude API in Python! I'm looping over the text and calling `print(text, end="")`. I want that live typing effect where each piece appears the moment it arrives. Am I missing anything?*

Add `flush=True` to the `print` call, so that each token is shown immediately. Do this whenever you print streamed Claude output:

```python
with client.messages.stream(
    model="claude-opus-5-6",
    max_tokens=64000,
    messages=[{"role": "user", "content": "Write a story"}]
) as stream:
    for text in stream.text_stream:
        print(text, end="", flush=True)
```

The loop reads from `stream.text_stream`, the Python SDK's iterator over incoming text, and `print(text, end="", flush=True)` writes each piece out as soon as you receive it.